After a reorganization, one systems operator at a large retailer is left covering work that several colleagues used to share. She wonders whether she could direct a very large fleet of devices by typing ordinary sentences. Tanium Atlas, the AI-powered intelligence layer described in Tanium Cloud's Claude Marketplace listing, is presented as the way to do this. According to the listing, a single operator using natural-language prompts can control millions of devices in seconds. The listing names three areas in which that operator can drive outcomes: endpoint management, exposure management, and security operations. It sums up Tanium Atlas as giving one person "the data, guidance, and reach that once took an entire team." The figure of millions of devices in seconds is the listing's claim about Tanium Atlas.